**`TracerProvider()` with a console exporter: a local check for the Anthropic Python SDK**

`TracerProvider()` builds the OpenTelemetry object that creates spans and passes them to an exporter. Give it a `SimpleSpanProcessor` wrapping a `ConsoleSpanExporter`, register it, and every span gets printed. The Anthropic client is constructed with no tracing arguments at all:

```python
from anthropic import Anthropic
from opentelemetry import trace
from opentelemetry.sdk.trace import TracerProvider
from opentelemetry.sdk.trace.export import ConsoleSpanExporter, SimpleSpanProcessor

provider = TracerProvider()
provider.add_span_processor(SimpleSpanProcessor(ConsoleSpanExporter()))
trace.set_tracer_provider(provider)

client = Anthropic()

message = client.messages.create(
    model="claude-opus-5-6",
    max_tokens=1024,
    messages=[{"role": "user", "content": "Hello, Claude"}],
)
print(message.content)
```

After this single request, the console displays one span, and its name is `anthropic.messages.create`.